**I've had a free Claude account for months and I'm thinking of buying Pro through the App Store over the holidays. Am I too late for the 2026 usage promotion?**

Probably not. For Pro, Max and Ultra, eligibility for the Holiday 2026 usage promotion's doubled usage depends on when your personal Claude account was created. It must be before December 21, 2026 at 10am PT, and you can still subscribe during the offer. App Store and Google Play subscribers are included. Team and seat-based Enterprise seats follow a similar rule: the organization must have been created before that cutoff, even if the person joins later. Allow a few minutes for the offer to show, and note that Anthropic may close it to new subscribers early.